**Clearer failures in a hobby project from 2023**

Théo revived a journaling bot that he had built in September 2023 on version 0.6.4 of the Anthropic TypeScript SDK. Its error logs didn't show the HTTP status, he checked for many error types one by one, and he had copied the SDK's repository by hand to try its latest code.

Version 0.6.5 (2023-10-11) covered the error problems. It added the status code to error messages and exported a root error type from the package. It also supported importing node or web shims manually, shims being the compatibility pieces for a given runtime.

The copying workaround is addressed by version 0.10.0 (2023-11-21), which allowed installing the package directly from GitHub. Théo needs 0.6.5 or later for the error improvements and 0.10.0 or later for the GitHub install.